**Three middlewares, one refusal: which ones run twice?**

*In the Anthropic SDK I register a logger, then the built-in refusal-fallback middleware, then a timer. A `client.beta.messages` request gets declined. What sees the second request?*

Only the timer. When a response has `stop_reason: "refusal"`, the refusal-fallback middleware sends the request again to a fallback model, and that second request passes through only the middleware registered after the refusal-fallback middleware. The logger was registered before it, so the second request skips the logger.

If the logger must also record the request to the fallback model, register it after the refusal-fallback middleware. This resend differs from the SDK's automatic retries, which pass through every middleware again. On streaming requests, there may be no second request, because the middleware can return the refusal without resending.